To hold a Zoom WebSocket open, a client can send a heartbeat, meaning a ping on a 30-second timer. The timer begins when the socket opens, calls `ws.ping()` only if `readyState === WebSocket.OPEN`, and is cleared when the socket closes. An arriving `pong` shows that the link is still alive. The Zoom plugin's `connection.md` guide in anthropics/knowledge-work-plugins wires these events in its `WebSocketManager` class:

```javascript
this.ws.on('open', () => {
  console.log('Connected');
  this.startHeartbeat();
});

this.ws.on('pong', () => {
  console.log('Pong received - connection alive');
});

this.ws.on('close', () => {
  this.stopHeartbeat();
});
```